Four views of a sculpture go to Claude in one Messages request from a museum cataloguing tool, each referenced by file ID. All four blocks set `"transformations": {"oversized_image": "error"}`, so the Claude API refuses any that it would resize. A rejection arrives giving dimensions and a target size, but nothing says which block failed.

That is how images supplied by URL or file ID behave. They are checked once their bytes have been fetched, and the message lacks the leading position. Only embedded base64 images are named by position, as in `messages.0.content.0: image dimensions 1920x1080 exceed...`. To have the error point at a block, embed the views:

```json
{
  "type": "image",
  "source": { "type": "base64", "media_type": "image/png", "data": "..." },
  "transformations": { "oversized_image": "error" }
}
```